Whenever Claude asks for a page that doesn't exist, a static-site repair agent crashes with an unhandled lookup error. The developer wants the run to carry on, with Claude told about the miss.

On the Claude API, each `tool_use` block (Claude's request to run a tool) gets a `tool_result` block in reply. Anthropic's Python example for reminding a quiet agent, which runs `claude-opus-5-6` on beta features, handles its `read_file` tool this way, with `FILES` mapping paths to text:

```python
path = str(block.input.get("path"))
results.append(
    {
        "type": "tool_result",
        "tool_use_id": block.id,
        "content": FILES.get(path, f"File not found: {path}"),
        "is_error": path not in FILES,
    }
)
```

`tool_use_id` repeats the block's `id`. An unknown path produces the "File not found" text with `is_error` true. Once every block is processed, the step's results return together in a single message: `messages.append({"role": "user", "content": results})`.